**Writing a summary for the assistant to read**

When chats in Grace's event-planning assistant grow long, her code asks Claude to "write a nice recap." The recaps read pleasantly, yet after the history is swapped for one, the assistant can't pick up where it left off on the seating chart.

Her recap is aimed at the wrong reader. The `SESSION_MEMORY_PROMPT` in the Claude Cookbook recipe "Session memory compaction" (January 2026, Python, `claude-sonnet-4-6`) asks for a structured summary that preserves everything needed to carry on, optimized for the assistant's ability to keep working. It opens like this:

```python
SESSION_MEMORY_PROMPT = """
Compress the conversation into a structured summary
that preserves all information needed to continue work seamlessly. Optimize for the assistant's
ability to continue working, not human readability.
```

The prompt continues with analysis instructions, a summary format with headings such as User Intent, Completed Work and Pending Tasks, and rules for preserving and compressing.